An inherited helper class in a pet-adoption site catches every failure from Claude and resends the request. The new maintainer suspects that much of this duplicates what the Java library does, and wants the list before deleting code.

The Anthropic Java SDK automatically retries these errors, up to two times by default:

- connection errors and timeouts
- 408 Request Timeout
- 409 Conflict
- 429 Too Many Requests
- 5xx server errors

One exception overrides the list. When a response includes an `x-should-retry` header, whose value is `true` or `false`, the SDK follows that header instead of the HTTP status.

The helper's handling of the listed cases repeats the SDK's own work. If the site needs more attempts, the client builder sets the count: `AnthropicOkHttpClient.builder().fromEnv().maxRetries(4).build()`.